**Q: Does the machining time quote-build reads from Fusion cover tool changes and finishing, or does something get added on top?**

A: Both can be added on top. According to the quote-build skill in the Claude for Manufacturing plugin, Fusion's `getMachiningTime` ignores the tool-change time it is given. The skill's CAM path therefore reads machining time per operation and adds tool changes itself: the `Tool change min` value from the Plant context (the plant's settings block) multiplied by the operation's tool-change count. Times that cover roughing only are labelled rough-only. If there is a finish pass the CAM setup does not cut, the feature path, which calculates cut time from cutting data, adds it, and it is labelled as coming from there.